**I have a parts list with no punctuation, one item per line. Would exporting it to PDF make Claude cite individual lines?**

Switching to PDF does not change the chunking method. For citations, the Claude API splits both plain text and PDF documents into sentences, and PDF citations are reported as page numbers. A list without sentences is a poor match for either.

The type built for this case is the custom content document. You supply a list of text blocks, and the API applies no additional chunking, so one part per block lets Claude cite a single part. Custom content is the recommended choice for lists, transcripts, special formatting and cases that need more granular citations.

```json
"source": {
  "type": "content",
  "content": [
    {"type": "text", "text": "M6 hex bolt x 12"},
    {"type": "text", "text": "Rubber gasket x 2"}
  ]
}
```